While drafting a methods paragraph, a lab manager is asked two things by a coauthor: whether mitochondrial reads were kept, and how many replicates were needed for the merged peak set. The run used default settings, so the answers are in the parameter table of the bio-research plugin's nf-core/atacseq 2.1.2 reference (anthropics/knowledge-work-plugins).

According to that reference, `--mito_name` is the mitochondrial chromosome name and defaults to chrM. `--keep_mito` controls whether mitochondrial reads are kept and defaults to false, so a default run does not keep them. `--min_reps_consensus` is the minimum number of replicates for consensus peaks, the peaks merged across replicates, and defaults to 1.

The lab manager can therefore report that mitochondrial reads were not kept, that the chromosome name was chrM, and that the replicate minimum was 1.